**Checking preserved thinking on Bedrock or Vertex AI**

Teams that call Claude through Amazon Bedrock or Google Cloud Vertex AI examine preserved thinking with their own client. They send the requests from that account and inspect `input_transformations` in each response, the array that lists thinking blocks dropped because earlier history changed on a model such as Claude Opus 5.5. The scripted route is unavailable for this traffic: captures recorded on either platform cannot be replayed by `drop_block_probe.py`, the Python probe, since it works only against the first-party Claude API.